**Looking for a working example instead of guessing**

A developer at a newspaper is hand-writing the process that picks up jobs for an archive-tagging agent. He has been working out the order of calls by trial and error and wishes he could read an implementation that already works.

For self-hosted Claude Managed Agents (beta), a custom worker calls the Environments Work endpoints directly and has to do what the SDK workers do. The source of those SDK workers serves as the reference, in three GitHub repositories under `anthropics`:

| Language | Repository | Directory |
| --- | --- | --- |
| Python | anthropic-sdk-python | `src/anthropic/lib/environments` |
| TypeScript | anthropic-sdk-typescript | `src/lib/environments` |
| Go | anthropic-sdk-go | `lib/environments` |

He can pick the language he reads most comfortably and compare it with his own handling of duties such as acknowledging work items, sending heartbeats, downloading skills and stopping each item.